A regional internet provider serves students, young families and retirees. Its support lead has a hunch that tickets from older customers end up in the wrong queue more often, and asks the developer of the Claude-based router whether everyone is served equally well.

This question belongs to the success criterion called bias mitigation, which measures Claude's fairness in routing across different customer demographics.

The developer audits routing decisions for potential biases, and does so regularly instead of once. Each audit works out routing accuracy, the share of tickets correctly assigned on the first try, for every customer group and compares the results. The aim is accuracy that stays consistent within 2–3 percent across all groups. If retirees' tickets trail the other groups by more than that margin, the audit has confirmed the support lead's hunch.